List Academy Enrollments is a beta Organization endpoint of the Claude API. It returns the Academy Enrollments of the organization's members. An Academy Enrollment is a record of one member's progress in one Claude Academy course, so every item in the list concerns a single member and a single course.

```
GET /v1/organizations/academy/enrollments
```